Claude Sonnet 4.6 is a previous-generation model in Anthropic's Sonnet line. It offers a 1M context window, and its output limit is 128K tokens. The model supports adaptive thinking, and that is the recommended thinking mode for it. New work that simply asks for the current Sonnet goes to a later model, Claude Sonnet 5.6.